`response.Content`, on the result of `client.Messages.Create` in the Anthropic C# SDK, holds `ContentBlock` items. Each one is a union wrapper around a concrete block such as a `TextBlock` or a `ThinkingBlock`, not the concrete block itself. A LINQ type filter therefore comes after `.Value`, which unwraps each item to its variant object.

```csharp
foreach (var text in response.Content.Select(b => b.Value).OfType<TextBlock>())
{
    Console.WriteLine(text.Text);
}
```

Replacing the filter with `.OfType<ThinkingBlock>()` selects the thinking blocks instead.